**A pairing session on a rejected compaction call**

Two developers were debugging a data-extraction agent on the Claude API. It used on-demand compaction (beta `compact-2026-09-04`), which returns a signed `compaction` block that summarizes messages already sent.

**Priya:** I copied the last request, added `"compaction": {"type": "summarize"}`, and the API rejected it.

**Tom:** Your extraction turns set `output_config.format` and force a tool. A compaction request can't carry `output_config.format`, `stop_sequences`, or a `tool_choice` of type `any` or `tool`.

**Priya:** So I strip those for this one call. Is `output_config.task_budget.remaining` the same?

**Tom:** It's stricter. That field gets a 400 on the compaction request and on every request that carries the block afterward.

**Priya:** Now I get a 200, but with no block and `stop_reason: "tool_use"`. My `instructions` say only "List the records extracted so far."

**Tom:** That sentence is now the entire summarization prompt. Custom `instructions` replace the server's prompt instead of adding to it, so you have to ask for text only and no tool call yourself. Blanking the value also changes things, because blank counts as absent.

**Priya:** The next attempt stopped with `max_tokens`.

**Tom:** The summary was cut off. Use 16,000 or more. On a streamed request, go to 64,000 at `xhigh` effort and to the model's output limit at `max` effort.

**Priya:** And if an attempt still comes back empty?

**Tom:** Read `stop_reason`, then resend with more room or fewer messages, whichever it suggests. The agent can also continue without a summary.